**Choosing the `model` value once a fallback has replied**

Whoever answered keeps the conversation. That is how to pick the model for a user's next message after a refusal on Claude Platform. Say a support bot requests Claude Sonnet 5.6, the request is declined, and Claude Sonnet 5.5 responds in its place. The customer's next question should go to Claude Sonnet 5.5, the model that responded, and not to Claude Sonnet 5.6, the model first requested. This is the later-turns rule of the refusals and fallback feature.